**What is generative AI actually good at right now?**

Claude Academy's AI Fluency for K-12 Educators course names three current capabilities of generative AI. The first is versatility across tasks: one system can handle many different kinds of work. The second is conversational awareness. The third is the ability to connect with external tools. These strengths sit alongside real limits, including knowledge cutoff dates, possible hallucinations, context window constraints and trouble with complex reasoning. An educator can see versatility firsthand by asking Claude to explain one familiar topic for a 2nd grader, a 7th grader and a new teacher in a single response.